Some companies should set up a new organization for the Enterprise Frontier Safeguards (EFS) beta on Claude Platform on AWS and leave their current one unconfirmed. For them, stating that the current organization is free of protected health information (PHI) is the step to avoid, both through the account team and in the Verification Portal. The companies affected hold a Business Associate Agreement (BAA) with Anthropic together with Legacy Zero Data Retention (ZDR). A BAA by itself doesn't prevent EFS use on this platform.